Model discovery, settings for organization plugins and a policy for built-in tools each received a managed key in the Claude Desktop release of 2026-05-19, v1.8089.0. Discovery is a true-or-false value under the MDM key `modelDiscoveryEnabled`. The plugin settings shipped as an object named `orgPluginSettings`. The tool policy, also an object, is `builtinToolPolicy`. Administrators deploy these MDM names through a plist or the registry.